A cost of $0.20–$0.35 per execution and a run time of about two minutes, described as two to five times less than the human equivalent, are figures reported for one deployment at solar installer Freedom Forever. Roughly 71% of incoming messages were handled from start to finish with no person involved, and the handed-off ones required far less human work. These results, given in Anthropic's case study, belong to the company's Claude-based permit email processing agent.